Jonas, a technical writer, wants to deliver his team's skills from a Model Context Protocol (MCP) server. He has read that creating, updating and deleting files over MCP is still being worked out, and he worries that the project has to wait for that work.

It does not. The published MCP Skills extension, associated with the Skills Over MCP Working Group, uses Resources (MCP's URI-addressed content) for file reads. It also defines directory reading, which is optional. The extension does not depend on filesystem write operations, so the planned create, update and delete work in the MCP Filesystems Working Group is no prerequisite for it.

The Filesystems charter lists Skills Over MCP as a related group and calls for coordinating on future resource operations that affect skills. Jonas can build on the published extension now, without assuming directory reading is always present.